Ninety seconds instead of an evening is how long a bid decision takes next year when this year's reasoning is already on record, according to `opportunity_sources.md` in Anthropic's grant-rfp-writer skill (Small Business plugin). The saving matters because nearly every solicitation comes back each year. For that reason the file singles out the no-bid reasons, noted whenever an opportunity is declined, as the pipeline table's most valuable column.